Web fetch, the Claude Platform tool named `web_fetch`, is offered on every model and is eligible for zero data retention (ZDR). Restrictions apply to Covered Models, and website publishers might retain request data, such as fetched URLs and request metadata, under their own policies. Versions from `web_fetch_20260209` onward use dynamic filtering, where Claude runs code to filter fetched content, so by default they are not eligible for Legacy ZDR or EFS ZDR. Dynamic filtering is turned off by a setting on the tool:

```json
{"type": "web_fetch_20260209", "name": "web_fetch", "allowed_callers": ["direct"]}
```